**Claude Platform on AWS · refresh credentials** is an option in Claude Code's `/login` menu that runs your `awsAuthRefresh` command, the same one named in the `AWS credentials expired or invalid` error, without restarting Claude Code. It requires an interactive session with `awsAuthRefresh` set. To reach it, run `/login`, choose **3rd-party platform**, and select the option under **Using 3rd-party platforms**. It is an alternative to running a command such as `aws sso login --profile myprofile` in another terminal.